**Which versions fail on any altered thinking-block rejection**

A conversation in Claude Desktop on 3P can end up failing on every subsequent message because the LLM gateway gave the provider's thinking-block rejection a different status code or substituted its own message. On models with preserved thinking, newer versions can recover from some of these rewrites, such as a `422` that retains the provider's wording. Either kind of change causes the lasting failure in Claude Desktop releases older than 18.19841.1.